# Timeline: A Community Skill's Life in the Legal Builder Hub

The Legal Builder Hub plugin (`legal-builder-hub`) in Anthropic's claude-for-legal repository discovers, installs and updates community legal skills. Its README calls it "the app store" for everyone who uses the other legal plugins.

**Stage 1: Recommendation.** On first run, `/legal-builder-hub:cold-start-interview` gathers the user's practice type, industry, team size and tooling comfort, then recommends a starter pack of community skills to match. It installs only those that the user picks.

**Stage 2: Discovery.** A skill can also turn up when the hub browses GitHub registries such as lpm-skills, or when it surfaces a related skill inside another legal plugin.

**Stage 3: Scanning.** The installer and the `skills-qa` skill each check the skill for signs of prompt injection: shell execution, credential asks, hidden unicode, external URLs, out-of-scope reads and writes, and claims of override or authority. These checks are labeled as AI-heuristic. Passing them does not amount to a security audit, and the user is still expected to read the text.

**Stage 4: Approval.** By design, the installer writes to disk only after a freshly typed `yes`, and it does not treat earlier messages as consent. It recommends a read-only subagent for fetching and analysis, a defense-in-depth measure that keeps Write capabilities unavailable until approval is given.

**Stage 5: Pause or removal.** If the skill goes wrong, `/legal-builder-hub:disable [skill]` silences it and leaves its files for later re-enabling, while `/legal-builder-hub:uninstall [skill]` removes it completely. The two commands act only on community skills that came through the hub and refuse first-party plugin skills. Their detailed workflows are in the `skill-manager` reference skill.